Per-turn hooks are the control points of the SDK tool runner for the Claude API: each iteration yields the assistant message before the tools run and lets your code intervene. The runner is also a beta feature. A manual agentic loop, which you write yourself, therefore suits two groups: developers who would rather not take the beta dependency, and those whose control flow doesn't fit the hooks, for example because it interleaves unrelated work mid-loop.